The resource `id` identifies one mounted `github_repository` within a Claude Managed Agents (beta) session. It is the first argument of `client.beta.sessions.resources.update(resource_id, {session_id, authorization_token})`, the call that rotates a repo's GitHub token on a running session. There are two places to get it. The `id` is returned when the session is created, and `resources.list()` returns it as well.